**Unreadable blocks still belong in the history**

Code that rebuilds an assistant turn from only its `text` and `tool_use` blocks strips out the reasoning Claude Sonnet 5.5 did before calling a tool. The Claude API lets such a request through, yet the model carries on without that reasoning. When returning tool results with extended thinking enabled, keep every block in its original order and leave signatures intact, since a signature that fails verification draws a 400. This applies even to blocks no person can read. The two types to preserve are `thinking` and `redacted_thinking`.